`operation`, `path`, `redacted_at` and `redacted_by` describe the change that a memory version records and its redaction state. Anthropic's example response for List Memory Versions, a beta Claude API endpoint on Amazon Bedrock, gives them these values:

```json
"operation": "created",
"path": "/preferences/formatting.md",
"redacted_at": null,
"redacted_by": null
```

Here the version records the creation of a memory at the file-like path `/preferences/formatting.md`. Both redaction fields are `null` because this version has not been redacted. The other possible `operation` values are `modified` and `deleted`.